# Design note: exposing existing functions to Claude without describing them twice

## Context

Our application keeps its data in places Claude has no way to inspect directly, such as databases, files and project management software. The Claude API reaches them through tools. We define a function, tell Claude its purpose and inputs, and Claude chooses when to call it.

## Problem

At the API level, every tool is a JSON schema made of a `name`, a `description` and an `input_schema`, and all of them are sent in the `tools` array of the request body. Writing that JSON by hand for each function amounts to writing the code twice. A manual loop that exchanges tool calls and tool results adds further boilerplate.

## Decision

We will use the tool runner from the Claude TypeScript SDK. A tool is defined a single time, and the runner manages the full tool use / tool result loop internally. A definition wraps a function we already have, as this one does for `getWeather`:

```typescript
import { betaZodTool } from "@anthropic-ai/sdk/helpers/beta/zod";
import { z } from "zod";

const weatherTool = betaZodTool({
  name: "get_weather",
  description: "Get today's current weather for a city.",
  inputSchema: z.object({
    city: z.string().describe("The city to check"),
  }),
  run: async ({ city }) => getWeather(city),
});
```

The helper's field is `inputSchema` in camel case, whereas raw JSON definitions use `input_schema`. Its value is a schema in Zod, a TypeScript data validation library, and it also validates the input Claude sends. The `run` field holds the code that executes when the tool is called.

## Constraints

- The tool runner is in beta.
- `betaZodTool()` requires Zod 3.25.0 or later.
- Services in other languages can adopt the runner too, since it also ships in beta in the Python, Ruby, C#, Go, Java and PHP SDKs.